Anything a document omits is lost to someone who will never reopen the underlying material. That reasoning is given to Claude Opus 5.6 directly:

```text
Keep each point tight, but never shorten the work by leaving points out: the reader uses it as the full record and will not re-read the sources, so anything omitted is lost to them.
```

Around that sentence, the model is told to set itself no word, page, or item target and to pair a brief summary with a body as long as required. Together they make up the full-detail system prompt text, added only when more detail is needed.